**Troubleshooting the setup of "Tool search with embeddings"**

This entry covers the Python notebook in the Claude Cookbook recipe "Tool search with embeddings", which pairs the Anthropic Python SDK with an embedding model to search tools by meaning.

**The install runs into build issues with pythran.** Check that you kept the `--only-binary :all:` part of the command, which the recipe includes to avoid exactly this. The `-q` flag only reduces what is printed.

```python
%pip install --only-binary :all: -q anthropic sentence-transformers numpy python-dotenv
```

**Updated packages do not seem to be in use.** The notebook kernel may need a restart after the install.

**A huggingface/tokenizers message says that the process was forked and parallelism is being disabled.** The message can appear in the install output. To silence it, either avoid using `tokenizers` before the fork or set the environment variable `TOKENIZERS_PARALLELISM` explicitly to `true` or `false`.

**The Claude client has no API key.** The client takes its key from the environment, so confirm that the `.env` file contains `ANTHROPIC_API_KEY=your_key_here` with your real key, and that it is loaded before the client is created.

```python
import anthropic
from dotenv import load_dotenv

load_dotenv()
claude_client = anthropic.Anthropic()
```

**A download begins when the embedding model loads.** This is expected on first use, when the model is fetched from HuggingFace.

```python
from sentence_transformers import SentenceTransformer

embedding_model = SentenceTransformer("sentence-transformers/all-MiniLM-L6-v2")
```

If you need to check vector sizes, this lightweight model produces 384-dimensional embeddings.